**Comparison: boards, widgets and board filters in the CorralData connector**

The CorralData connector gives Claude both read and write access to CorralData boards, datasets and widgets. Working through natural language via AskCorral, Claude can build and update dashboards and data apps, manage filters and schemas, and run and validate SQL. Three of the connector's tool families are named for the objects they handle, and they can be lined up by the verb in each name.

| Verb | Boards | Widgets | Board filters |
|---|---|---|---|
| List | `list_boards` | `list_widgets` | `list_board_filters` |
| Get | `get_board` | `get_widget` | `get_board_filter` |
| Create | `create_board` | `create_widget` | `create_board_filter` |
| Update | `update_board` | `update_widget` | |
| Family-specific | `duplicate_board` | `bulk_update_widgets` | |

All three families share a common core of list, get and create. The first two verbs correspond to the reading side of the connector, and the third belongs to the writing side.

Boards and widgets each have five tools in this lineup, and their first four follow the same pattern. They part ways at the fifth. For boards it is `duplicate_board`, whose name indicates copying, whereas for widgets it is `bulk_update_widgets`, whose name indicates changing several at once.

Board filters form the smallest of the three groups, with `list_board_filters`, `get_board_filter` and `create_board_filter`. Each of these names carries the word "board," which ties the filter tools to boards.